Picture a grant writer at a wildlife charity signing in after maintenance and finding her agents missing, or a colleague's resources suddenly hers. The charity's developer wants to rule that out while moving sign-in to HTTPS, which self-hosted Claude Managed Agents requires for upgrades from 0.17.0 or earlier.

The server records who owns a resource with two values: the issuer entry's `name` and the caller's subject, meaning the ID that `subject_claim` selects. Changing the provider, the entry `name`, or the subjects can make callers lose access to their own resources or take over someone else's. All three must stay the same.

So the move begins with a check: every caller must have the same subject at the HTTPS address as before. If any subject differs, the developer stops and follows the documentation in the new release's archive.